# Trade-off analysis: letting the server read Amazon Bedrock's model lists

An operator who connects a self-hosted Claude Managed Agents server to Amazon Bedrock has to grant AWS permissions in two groups. One group is always needed, and the other can be skipped.

The starting point is this block in the server's settings file:

```yaml
inference:
  provider: bedrock
  region: us-east-1
```

No credential appears in it. Calls are signed with whatever the AWS SDK's default credential chain locates on the host: a task role or a pod identity, or on a workstation `AWS_PROFILE` or `AWS_ACCESS_KEY_ID`. The permissions below belong to that identity.

**Always needed.** Grant `bedrock:InvokeModel` and `bedrock:InvokeModelWithResponseStream` on the models you use and also on the inference profiles you use. Profiles matter because the server, by default, puts `us.anthropic.` in front of every model ID, and the result names a cross-region inference profile. If you set `inference.model_id_prefix` to something else, such as `global.anthropic.`, the server uses that family of profiles instead. The models must also be enabled in the AWS account.

**Skippable.** `bedrock:ListFoundationModels` and `bedrock:ListInferenceProfiles` are granted on resource `*`. They let the server read Bedrock's model lists.

| Choice | What you grant | Effect |
| --- | --- | --- |
| Keep the list reading | Both list permissions on `*` | Agents can use a model newer than the server's release |
| Set `inference.list_models` to `false` | Neither list permission | The server skips the lists |

The second choice looks like this:

```yaml
inference:
  provider: bedrock
  region: us-east-1
  list_models: false
```